A cycling-route app's developer is about to swap `claude-opus-5-5` for `claude-fable-5-2` when a colleague mentions that the company's account still has an older agreement under which data isn't retained. That agreement decides what happens first.

The arrangement is Legacy ZDR, short for legacy zero data retention. Claude Fable 5.2 requires 30-day data retention and isn't available under Legacy ZDR unless Anthropic expressly authorizes it. If the team switches anyway, every Claude API request to Claude Fable 5.2 returns a 400 `invalid_request_error`.

Before any other migration step, the organization either enables 30-day retention for the workspace that will call the model or confirms eligibility with its Anthropic account team. Updating the model ID and testing the code come after that.